**We have about 1,200 branch offices. One allowlist entry each on our Claude organization, loaded in one call?**

Neither part fits. The Admin API for the IP allowlist (beta, header `anthropic-beta: admin-ip-allowlist-2026-10-22`) applies three size limits:

- The list holds up to 1,000 ranges.
- One request makes up to 450 changes, counting ranges added plus ranges removed.
- A range that you add can be no broader than `/8` for IPv4 or `/32` for IPv6.

You need to combine some offices into broader ranges and load the result over several requests. A range or list that is already over these limits can stay as it is. Think before trimming one, though, because a removed range that is over the limits can't be added back.